# Code review checklist for a Zoom Meeting SDK raw data app on Linux

A reviewer can check a raw data app against the Linux reference of the Meeting SDK skill in the Zoom plugin, a partner-built Claude plugin in the anthropics/knowledge-work-plugins repository.

- **Were signatures verified in the SDK headers?** The reference warns that sample code may use outdated method names and that methods and types can differ between SDK versions. The header files are authoritative.
- **Are the InitParam fields right?** The `tagInitParam` structure holds `strWebDomain`, shown as "https://zoom.us", along with `strBrandingName`, `strSupportUrl`, `emLanguageID` (such as `LANGUAGE_English`), `rawdataOpts`, `obConfigOpts` and `wrapperType`. Crash dumps depend on `enableGenerateDump` and logging on `enableLogByDefault`. The log file size, `uiLogFileSize`, is measured in MB with a default of 5.
- **How does the app qualify for raw data?** Any one of these suffices: being host, being co-host, receiving recording permission from the host, or holding a recording token (`app_privilege_token`).
- **Is the video resolution a listed value?** `videoHelper->setRawDataResolution(...)` is shown with five settings: `ZoomSDKResolution_90P`, `ZoomSDKResolution_180P`, `ZoomSDKResolution_360P`, `ZoomSDKResolution_720P` and `ZoomSDKResolution_1080P`.
- **Does shutdown follow the reference order?** It begins with `unSubscribe()` on the video helper and the audio helper. Next come `DestroyAuthService`, `DestroySettingService` and `DestroyMeetingService`, each called only if the service exists and followed by setting its pointer to NULL. The final call is `CleanUPSDK()`.